A data engineer's dashboard draws tables from the structured results of an external MCP (Model Context Protocol) database tool. After an upgrade, the largest queries show empty tables while small ones still render.

The dashboard reads `tool_use_result` from the Claude Agent SDK for TypeScript, and version 0.3.287 capped what that field carries for MCP tools. From that version, `structuredContent` longer than 1,048,576 JSON characters was left off and `structuredContentOmitted: true` was set. His code should check that flag and tell users the result was too large to include.

Two kinds of tool were excepted from this cap: SDK-server tools, which run on in-process SDK servers, and MCP Apps tools. Version 0.3.295 later gave MCP Apps tools a limit of their own, leaving off `structuredContent` or `_meta` over 8,388,608 JSON characters.